**`make update-runtime-env` and `make get-runtime`**

`make update-runtime-env` and `make get-runtime` are the two Makefile targets in the runtime creation and configuration step of the deployment checklist for Anthropic's archived Long-Horizon Coding Agent demo, an agent built on AWS Bedrock AgentCore. The checklist in LEARNINGS.md says to always pass the region explicitly to the first target, with `<REGION>` being the target AWS region. The second target is run afterwards, and the deployer waits for `"status": "READY"`.

```bash
make update-runtime-env AWS_REGION=<REGION>
make get-runtime
```